After a reorganisation, Hana, an administrator at a travel company, finds that the headings used to sort her staff's abilities in Zoom are out of date. She needs to add two headings, rename one and remove another. In the Zoom Contact Center API these headings are skill categories, and they have their own paths beneath `/contact_center/skills`. The Zoom plugin in Anthropic's knowledge-work-plugins repository records five operations for them.

```
GET    /contact_center/skills/categories                    listSkillCategory
POST   /contact_center/skills/categories                    SkillCategoryCreate
GET    /contact_center/skills/categories/{skillCategoryId}  getSkillCategory
PATCH  /contact_center/skills/categories/{skillCategoryId}  SkillCategoryUpdate
DELETE /contact_center/skills/categories/{skillCategoryId}  SkillCategoryDelete
```

Hana lists the existing categories with GET, sends a POST for each new one, then uses PATCH and DELETE on the path that carries the category's ID. The base URL is `https://api.zoom.us/v2`, and the required scopes should be checked on each API Hub operation page first.